Three open tickets at a board-game rules assistant share a root: the token tally built from individual Claude responses isn't trusted, nobody knows whether last sprint's change helped, and no alert fires when usage jumps.

Organization-level data from the Usage and Cost API addresses all three. It gives precise token counts and usage patterns, so the team doesn't rely solely on response token counting. It supports monitoring product performance, measuring whether a system change improved it, and setting up alerting. The same data helps optimize prompt caching or specific prompts so that allocated rate limit capacity is used efficiently. The usage endpoint, `/v1/organizations/usage_report/messages`, measures uncached input, cached input, cache creation and output tokens, and requires Admin API credentials. The API is legacy and supported for Claude Console organizations; new integrations should use the Usage and Cost Analytics API (beta).